**Four gates to pass before submitting an EFS application**

These gates are for a company that serves outside customers and wants Enterprise Frontier Safeguards (EFS), currently in beta, on Claude Platform, Claude Platform on AWS or Claude Models on Google Cloud (Anthropic managed).

**Gate 1: Does health data exclude the organization?** EFS is closed to an organization that has HIPAA readiness turned on. On all three platforms, accepting the terms grants EFS only to organizations that don't process protected health information (PHI), and holding a Business Associate Agreement (BAA) with Anthropic makes no difference to that.

**Gate 2: Does the company have both a BAA and Legacy zero data retention (Legacy ZDR)?** If so, EFS goes in a new organization. Give no confirmation that the current organization is PHI-free, whether in the Verification Portal, where companies apply to Anthropic's programs, or through the account team.

**Gate 3: Are customers served from a separate organization?** If they are, that organization submits the application, and the portal stays unopened from the internal one. The internal organization is then handled by platform:

- On Claude Platform, link it after approval. Opening the portal from it sooner can block the link.
- On Claude Platform on AWS or Claude Models on Google Cloud (Anthropic managed), contact the account team about using EFS there.

**Gate 4: Can outside users prompt the model and get open-ended responses?** A product built on Claude that allows this is a promptable offering, and it falls outside the application. Each of its customers needs to apply for EFS or for Legacy ZDR, unless Anthropic permits the company to check eligibility itself. The company can still submit, and the application covers its internal use.